**`io.modelcontextprotocol/files`**

`io.modelcontextprotocol/files` identifies File Uploads and Downloads, the experimental MCP extension behind file transfers for Claude connectors. File transfers let a tool on an MCP server receive a user's file from Claude or return a file to Claude. They are meant for developers with a remote MCP server that already works as a connector in Claude. Because the extension is experimental, developers who build on it should expect breaking changes.